On Thursday evening, Tomás, an operations lead at a furniture manufacturer, has six pages of rough writing in Word about a warehouse reorganization. The ideas are all present, but the text is uneven and reads like notes to himself. His director expects a finished report on Monday, and Tomás would prefer not to switch to another program to get it into shape.

The product for this job is Claude for Word. It can be used to take a rough draft and turn it into a polished, finished document without leaving Word. Tomás starts from the draft he already has, works on it with Claude directly in that document, and ends with the finished report in the same application where he wrote the first messy version. The whole path from rough draft to final document happens inside Word.